Oksana maintains internal tools for a nonprofit, and she has two chores this year: update the Claude Code settings for staff who are on no configured team, and later remove those fallback settings entirely.

Both go through one path of the beta Claude Code Managed Settings API. The default settings are what members outside every RBAC Group in `rbac_group_order` (the ordering of member groups) receive in `rbac_groups` mode. She reads them with:

```
GET /v1/organizations/claude_code/managed_settings/rbac_group_default
```

She changes them with:

```
POST /v1/organizations/claude_code/managed_settings/rbac_group_default
```

The POST sets the default or replaces an existing one. Clearing the default uses the same POST with `null`, whereas a single group's settings are removed with a DELETE request on that group's path.